A request to increase a usage credit spend limit, once decided, reaches the Compliance API as `extra_usage_spend_limit_increase_request_approved` or `extra_usage_spend_limit_increase_request_denied`. Creating, updating or deleting the limit is logged as `extra_usage_spend_limit_created`, `extra_usage_spend_limit_updated` or `extra_usage_spend_limit_deleted`. Claiming a promotional usage credit grant gives `extra_usage_credit_granted`, and turning on usage credit billing for an organization gives `extra_usage_billing_enabled`. When filtering `GET /v1/compliance/activities` for usage credit events, note that every one of these type names begins with `extra_usage_`.